Data across a company's organizations can be read with Compliance API keys created at the parent level, even though a parent role gives no access inside an individual organization by default. Members, roles, settings, and security controls such as IP allowlisting, tenant restrictions, and session duration remain with each organization. That is how Claude Enterprise centralized management divides control between a parent organization, which represents the whole company, and the organizations under it.